One million base input tokens on Claude Opus 5.6 cost $4 at the standard rate, which with no discount becomes 400 units at $0.01 USD each. This is how Anthropic computes the quantity it reports to a marketplace: price the tokens in USD at standard per-model, per-feature rates, apply any negotiated discount, then convert. The resulting units are Claude Consumption Units (CCUs), and the process applies to both Claude in Microsoft Foundry and Claude Platform on AWS.